A developer building a language-tutoring service pastes her Anthropic organization ID into an AWS KMS key policy exactly as she copied it, prefix included. When she checks the key in the Claude Console, she gets **Connection failed**.

Verification of customer-managed encryption keys (CMEK) on AWS KMS depends on two conditions in the key policy. The `org_uuid` condition must list the Anthropic organization ID as the UUID alone, without the `org_` prefix. Removing those four characters corrects her paste.

While the policy is open, she reviews the second one. If the policy has a `compartment_uuid` condition, it must list the compartment ID of each workspace the key is attached to. A workspace missing from that list also makes verification fail, so she adds any absent compartment IDs and clicks **Verify** again.